**Why a Zoom webhook handler should be idempotent**

A handler that receives Zoom webhooks needs to give the same outcome whether it processes a delivery once or several times, a property called idempotency. The reason is the delivery model, under which a notification may be repeated. The partner-built Zoom plugin for Claude, part of the anthropics/knowledge-work-plugins repository, states this in the "Webhooks" part of its troubleshooting file `common-issues.md` and names the model at-least-once delivery.